**Q: I administer Claude for Government for my team. How do I push a skill out to everyone's Claude Desktop, and how do I pull it back later? I assume I need to package it as a plugin first.**

Packaging it first is optional. To distribute a skill (instructions that Claude loads when a task matches them) to the members you manage, upload it in the admin portal, either on its own or in a plugin.

Whichever way you upload it, members receive the skill in a plugin. That determines how you maintain it: update the plugin to change the skill, and remove the plugin to retire it. This holds even for a skill that you uploaded on its own.